Borrowing a habit from package managers, a developer at an apartment-moving app treats "no version given" as "always latest". Their move-coordinator assistant points at a packing-list helper with no version number, and months of helper improvements never reach it.

In Claude Managed Agents, which is in beta with the `managed-agents-2026-04-01` header, a reference in `predefined_agents` (the agent list under `subagents` or `workflows`) does not float. When `version` is omitted, the reference is set to whichever version is latest at that moment, and it stays there as later versions appear.

That moment is the creation of the listing agent, or a later update to it that includes the list. To pick up the improved packing-list helper, the developer updates the move coordinator and sends the list again. A reference without `version` in that update is set to the then-latest version and stays fixed once more.